**Q: When is the Run in background option supposed to show up in the Claude Code VS Code extension? It seems instant sometimes and delayed other times.**

The timing depends on what it appears under. For a subagent, meaning an agent that Claude spawns, **Run in background** appears as soon as Claude starts waiting for one that it spawned from the main conversation. Under a command, the action appears after about two seconds.

Many subagents won't have the action at all. By default in VS Code, most subagents don't show it: a subagent that started in the background isn't being waited on, and the action is limited to subagents that the main agent spawned.